**Does Anthropic actually review government demands for user information, or does anything official-looking go straight through?**

Every one is reviewed. Anthropic evaluates each government request for user information to ensure that it is legally valid, and it may reject a request that is overly broad or vague. This check supports its main rule, which is to disclose information about customers or end users only in accordance with valid legal process, for example a validly issued subpoena or warrant. That rule has an exception when Anthropic believes an emergency may result in imminent physical harm or death and that providing the information without delay may avert it.